An engineer supporting a travel research team has two wishes for the team's Claude Managed Agents agent. Its searches should stay on a handful of railway and tourism sites, and a few outdated timetable sites should be off limits when it fetches pages. He needs to know which settings express each wish.

Two parameters cover this: `allowed_domains` and `blocked_domains`. Either one can be set on the agent's `web_search` tool or its `web_fetch` tool, and they decide what the agent reads on the web. Anthropic's changelog entry of August 19, 2026 illustrates the feature with this pairing:

- `allowed_domains` on `web_search`
- `blocked_domains` on `web_fetch`

That pairing matches his case. The railway and tourism sites go in `allowed_domains` on `web_search`, and the outdated timetable sites go in `blocked_domains` on `web_fetch`.